**Q: My project instructions have grown to several pages because I figured more detail always helps Claude. Should I keep adding to them?**

Trimming them is the better move. Keeping project instructions concise is one way to make the most of Claude's context window, the limited space of tokens available in a conversation. Claude performs best when project instructions cover three things:

- general context around the project
- key guidelines
- Claude's role

As an illustration, instructions for a newsletter project might say what the newsletter covers, list the main style guidelines, and state that Claude acts as an editor. For larger bodies of information, projects use retrieval-augmented generation (RAG), which loads only relevant content into the context window.